A `betaTool()` definition describes its input with JSON Schema, but the beta tool runner in the Claude TypeScript SDK never tests incoming input against that schema at runtime. Validation is the job of the tool's own `run` function, which should confirm that each field exists and has the expected type before doing any work. The sibling helper `betaZodTool` behaves differently: its inputs are validated before `run` is called.

```typescript
// Used as the run function of a betaTool() tool
async function run(input: { location?: unknown }) {
  if (typeof input.location !== "string") {
    return "location must be a string";
  }
  return `72°F and sunny in ${input.location}`;
}
```